**How do I fetch one specific compliance review case through the Claude API?**

*I have the ID of a review case and want only that record, nothing else. Which endpoint is it?*

Use Get Review Case, a beta endpoint of the Claude API: `GET /v1/compliance/review/cases/{case_id}`. It reads one compliance review case, which is a record of an organization's messages that Anthropic flagged and sent to that organization to review. Put the case ID (it has the form `rvc_...`) in the path where `{case_id}` appears. The call can be made with an Admin API key that carries the `read:compliance_review_cases` scope, and a successful request returns a `BetaComplianceReviewCase` object describing that single case.